To send a prompt to `claude-opus-5-6` from a synchronous Python script and print the answer, make one request and then walk through the reply. The reply comes as content blocks in `message.content`, so the script checks each block's type and reads `block.text` from text blocks. In the Anthropic Python SDK, the request is made by `messages.create` on the `Anthropic` client.

```python
from anthropic import Anthropic

client = Anthropic()
message = client.messages.create(
    model="claude-opus-5-6",
    max_tokens=1024,
    messages=[{"role": "user", "content": "Name three rivers."}],
)
for block in message.content:
    if block.type == "text":
        print(block.text)
```